A parser for Security posture results from Claude Platform's Compliance API does not have to handle missing keys, because the response never leaves a field out. What it must handle is the absence of a value. Fields such as `desired_state`, `setting_name` and `attestation` on a security control can be empty, and in that case the key still appears, set to `null`.